`chown` and `chmod` alone don't repair a preinstalled Claude Desktop program file, the remote server or Claude Code, on a Linux SSH host. Another account that opened the file for writing while its owner or mode was wrong can still change the contents afterward. For a wrong owner, mode or checksum, work as root, delete the file under `/usr/libexec/claude-desktop-ssh`, and install it again.